**Seeing "Publish" or "Share & copy link" on an artifact**

You open an artifact in Claude, look for the usual "Share" options, and find "Publish" or "Share & copy link" instead. The first label belongs to Free, Pro, Max, and Ultra plans, and the second belongs to Team and Enterprise plans. Either label tells you what kind of artifact you have: a legacy artifact, made in a chat, which is shared through separate steps from the ones other artifacts use.